**Q: Progress updates, thinking titles, interleaved thinking: these all sound like the same thing in the Claude API. Are they?**

They are three distinct parts of Claude's thinking feature, in which Claude reasons in thinking blocks before answering.

- **Interleaved thinking** is about when Claude reasons. It thinks between tool calls, considering each result before it acts.
- **Progress updates** are short notes that Claude writes between tool calls. They come back as text, and the reasoning behind them stays hidden.
- **Thinking titles** are short status lines that say what Claude is working on. They are streamed while Claude thinks.

So for a status line during thinking, use thinking titles. For a readable note between one tool call and the next, use progress updates.